Reusing a synchronous request hook from the `Anthropic` client on the async client of the Anthropic Python SDK is not an option, because `AsyncAnthropic` takes async middleware only. The function has to be rewritten. Its `def` becomes `async def`, and the forwarding line gains an `await`, as in the example below. The type names change too: where the synchronous version has `CallNext` and `APIResponse`, the async one has `AsyncCallNext` and `AsyncAPIResponse`.

```python
async def pass_through(request, call_next):
    return await call_next(request)
```